**Q: Where's the definitive list of which Claude Enterprise features our HIPAA BAA covers?**

Use the Implementation Guide for HIPAA Entities, hosted on the Anthropic Trust Center. It is the authoritative reference for the HIPAA-ready Claude Enterprise offering: it records the status of every feature (covered by your Business Associate Agreement, available but not covered, or disabled) and contains the detailed implementation requirements and technical specifications.

You have to request access before you can view it. If your email domain matches an existing customer account, the request is approved automatically. The guide can also be downloaded directly during the HIPAA setup flow in organization settings.